**The service account needs admin too**

Being an admin of your Claude Console organization is only part of the setup when a workload, such as a job that saves flagged messages, must read what a Safety Case lists. The service account attached to the rule has to hold the admin role as well. The match should name a single, exact workload identity. On Claude Platform, these are the requirements for a Workload Identity Federation rule that you create in the Claude Console with the `flagged_messages:read` scope of the Safety Cases API (beta).